**Q: Where does the Vertex AI course on Claude Academy cover prompt caching?**

Look in the "Features of Claude" module of "Claude on Google Cloud". Prompt caching gets three lessons there: "Prompt caching", "Rules of prompt caching" and "Prompt caching in action". Before those, the same module has one lesson each on extended thinking, image support and citations, in that order. "Features of Claude" is the sixth topic module, placed after Retrieval Augmented Generation and before Model Context Protocol, and it closes with the "Quiz on features of Claude".